The prompt behind Hana's real estate listing writer has grown into one long block of text. Her instructions, the property details and her style notes all run together, and she wants recognized methods for reworking it instead of adding yet another paragraph at the bottom.

Two named techniques from prompt engineering for Claude are structuring a prompt with XML tags and multishot prompting. Prompt engineering is the toolkit of best practices that helps Claude understand exactly what is being requested and how it should respond, and these two techniques sit in it alongside many other approaches. Since Hana's immediate trouble is a lack of structure, organizing the prompt with XML tags is a natural first experiment, and multishot prompting is a second one to try. Whether either change improved her listings is a question for prompt evaluation, the automated testing that measures a prompt's effectiveness.